**Step 4 of `/legal-response`: details for a data subject request**

`/legal-response` is a skill in Anthropic's Legal Productivity Plugin, kept in the GitHub repository anthropics/knowledge-work-plugins. Its Step 4, Gather Specific Details, tells Claude to prompt the user for what is needed to customize the reply. For a data subject request, a person's request about their personal data, there are five items: the requester's name and contact information, the type of request (access, deletion, correction, portability or opt-out), what data is involved, the applicable regulation (GDPR, CCPA, CPRA or other), and the response deadline.

```
/legal-response dsr
```